A newly hired lawyer at a small beverage company wants to see how a candidate drink name fares in a quick check, but she has not yet set up anything about her practice. The `/ip-legal:clearance` skill, the first-pass trademark triage in the ip-legal plugin of Anthropic's claude-for-legal GitHub repository, has a route for her. When the practice profile still contains `[PLACEHOLDER]` or `[Your Company Name]`, she can say "provisional." The clearance then runs normally against generic defaults: middle risk appetite, lawyer role, US jurisdiction (USPTO plus common-law), and no playbook. With no playbook, the skill tells Claude to do the full analysis rather than match against a position list. This lets her see what the skill does before committing to setup. The result remains a first pass, not a clearance opinion.